**Don't build on `agent.message` for all text**

`agent.message` is an event that carries text from the agent on a Claude Managed Agents (beta) stream, such as a drafted release note or the outcome of a deploy. A client written without async tools may expect it for everything that the agent says. In a session with async tools, where the agent keeps working while tool calls run, the client shouldn't depend on that event for all of the agent's text.